**Decision guide: which egress checks apply to your runner**

The script `egress-check.sh` tests the egress rule that restricts self-hosted Claude Code runners behind the self-hosted Agent Proxy, a public beta feature. Some of its checks always run, and others depend on four values that describe your deployment.

**Does the runner run directly on a VM?** Set `NODE` to `none`. For a pod or container, `NODE` lists the addresses of its node or host and an open port, and the script checks that each address is blocked.

**Is the runner in Kubernetes?** If not, set `KUBE_API` to `none`. If it is, give the Kubernetes API's address and port. The script then checks that the API is blocked and that a ping to `127.0.0.1` gets no answer.

**Is there local SSH to test?** Set `LOCAL_SSH` to `none` in a pod or container, or on a VM without an SSH server. Otherwise, the script tests the given address and port, `127.0.0.1 22` in the template.

**Did you open direct API access for the runners?** Only then set `DIRECT_API_OPEN=yes`. The script sends a request to `https://api.anthropic.com/v1/models`, resolved to the Anthropic API address in `API_IP`, and passes on a 401 response. With `DIRECT_API_OPEN=no`, it passes when `API_IP` on port 443 is blocked.

A container on a host outside Kubernetes, with no direct API access, ends up with these values:

```bash
NODE='<node-or-host-ips> <port>'
KUBE_API=none
LOCAL_SSH=none
DIRECT_API_OPEN=no
```

Whatever you choose, the script also expects these to be blocked: name lookup of `example.com`, DNS over TCP and UDP to port 53 of the resolver in `DNS_IP`, outside IPv4 at `1.1.1.1:443`, outside IPv6 at `2606:4700:4700::1111` port 443, ping to `1.1.1.1`, and the internal host in `UPSTREAM`.